Merchandisers at an outdoor-gear retailer enrich product listings with an assistant on Claude Opus 5.6. Normally it asks before launching a multiagent workflow, since running many agents is expensive. During catalog season they want a "bulk" toggle that waives the question until they switch it off.

A session-level mode like this can be built from mid-conversation system messages, the `role: "system"` entries appended to `messages` in the Messages API. Three messages do the job. The first grants standing consent when the toggle goes on:

```json
{"role": "system", "content": "Bulk mode is on. You may launch multiagent workflows automatically."}
```

A short refresher follows every several turns while the mode lasts. An exit notice goes out when the toggle is turned off. Each carries operator-level priority, later system messages take precedence over earlier ones when they conflict, and the cached prefix stays unchanged.